Priya runs a small bakery and uses Claude Code to maintain her ordering website. She is not a programmer, and whenever an error line appears while Claude is working on her files, she stops the session and starts over, losing her progress.

Most of those restarts are unnecessary. What she is seeing are tool errors: messages that come from Claude's tool calls, the requests Claude makes to use a tool during a task. In Claude Code, Claude corrects most tool errors on its own, with no change from the user. With `No such tool available`, for example, Claude receives the error as the call's result and the turn continues.

Some tool errors do need something from the user, such as turning a disabled MCP server back on from `/mcp` when Claude needs that server's tools. This holds in the CLI, the Desktop app and cloud sessions.